**Questions and answers on reading plant systems with Claude for Manufacturing**

These answers reflect `shared/absent-is-not-zero.md`, the guidance that the skills in Anthropic's Claude for Manufacturing plugin have in common.

*Why do missing and stale data do so much damage in a plant?*
The guidance points to how plant data is built and delivered. No single database exists. Five to eight systems, purchased by different departments at different times, each give the same physical thing their own identifier, so joins keep failing and each failure looks like an absence. Most data also comes as scheduled files, and those exports stop without raising an error while downstream figures go on being presented as today's.

*What happens when an expected custom field is not there?*
Customers add their own fields, and the guidance singles out NetSuite as heavily customised per account. A missing custom field is not a failure. Skills are told never to hard-fail on one, but to fall back and report what could not be read.

*Can quantities simply be summed?*
Not until the units are known. Units differ without warning: each versus box of twelve, inches versus millimetres, pounds versus kilograms. A skill should detect the unit-of-measure column and flag a mismatch instead of silently adding across it. In the words of the guidance, "A total computed across two units is not a total."

*Is the total from a paginated or constrained call acceptable?*
Only with a label. Such a call describes its own slice of the data. A total has to come from an unconstrained source or be marked as partial.

*Which wins when a payload has both a summary and its underlying rows?*
The rows do. The skill totals them itself, because the guidance treats a summary as a convenience only.